**Agent Proxy in Claude Tag**

Agent Proxy is the network boundary between a Claude Tag sandbox, the isolated environment where Claude works on a Slack thread, and everything else. It checks outbound requests against the rules an admin configured, then decides whether each one proceeds and what credential, if any, travels with it. Anthropic runs Agent Proxy for Anthropic-hosted environments. It is separate from a self-hosted Agent Proxy, which an organization runs in its own network.